**Pick one effort level before a no-thinking conversation starts**

Running a conversation without thinking on a Claude model that limits effort calls for a decision up front. The level can be `high` or anything lower, and it has to remain fixed. Going above produces a 400 `invalid_request_error`:

```text
output_config.effort 'xhigh' is not supported when thinking is disabled on this model. Use effort 'high' or below, or enable thinking.
```

`max` is refused likewise. Switching levels later also fails with a 400, whose `messages.N:` prefix locates the message responsible. Only some models impose this, and it applies when thinking is off through `"disabled"` or `"between_tools"`.